**Which SDKs ship `EnvironmentWorker`**

`EnvironmentWorker` wraps the poll, dispatch and tool-execute loop for a `self_hosted` Claude Managed Agents (beta) environment. It and the poller helper ship in the Python, TypeScript and Go SDKs only, and are absent from Java, Ruby, PHP, C# and Rust. The Python import is:

```python
from anthropic.lib.environments import EnvironmentWorker
```

The `ant` CLI is the alternative to those three languages. On Claude Models on Google Cloud (Anthropic managed), neither the helpers nor the CLI worker is supported.